Nadia maintains a Go service that sets up each new team's environment. One checklist step is still manual: someone sends a request to /v1/organizations/federation_rules by hand, then fetches the same URL to confirm the entry is there.

She can automate both halves with the Anthropic Go SDK's beta service `client.Beta.Organization.Federation.Rules`, which represents a federation rule as `anthropic.BetaFederationRule`. Calling `New` with `anthropic.BetaOrganizationFederationRuleNewParams` sends POST /v1/organizations/federation_rules and returns `*anthropic.BetaFederationRule`. Calling `List` with `anthropic.BetaOrganizationFederationRuleListParams` sends GET to that path and returns `*pagination.PageCursor[anthropic.BetaFederationRule]`. The code uses her SDK client, `client`, and a `context.Context`, `ctx`.

```go
var create anthropic.BetaOrganizationFederationRuleNewParams // fill in first
rule, err := client.Beta.Organization.Federation.Rules.New(ctx, create)

var list anthropic.BetaOrganizationFederationRuleListParams
rules, err := client.Beta.Organization.Federation.Rules.List(ctx, list)
```